**Q: We use Claude Code embedded inside another vendor's platform. I figured our managed settings always have the last word on models. Is that right?**

Not on every platform. When a platform embeds Claude Code and sets `CLAUDE_CODE_PROVIDER_MANAGED_BY_HOST`, the host's model configuration takes precedence over your managed model settings. There is one part that survives: a managed `availableModels` allowlist, the list of models your users may select, stays in force unless the host supplies its own allowlist. So check two things with the vendor: whether the platform sets that variable, and whether it provides its own `availableModels` list.